A site engineer is working out the order of trades for a renovation where each decision affects the next. When he uses a language model for it, he types prompts like "now reconsider step two" by hand, trying to get it to work through the problem in stages and revisit earlier choices.

Among the current official Model Context Protocol (MCP) reference servers, Sequential Thinking is the one aimed at this kind of work. MCP servers let language models securely access tools and data sources, and Sequential Thinking supports dynamic and reflective problem-solving through thought sequences. Its code is at https://github.com/modelcontextprotocol/servers/tree/main/src/sequentialthinking, with the folder name written as one word. To use it with Claude, he adds it as a named entry under `mcpServers` in his configuration.